**Do I have to hand-write HCL for resources that already exist?**

*We've got Anthropic resources that predate our Terraform setup. Can Terraform write the resource blocks for me, and where do I find the ID?*

Terraform can generate them. Each resource's reference page for the Anthropic provider on the Terraform Registry shows its import ID. Put that ID in an `import` block:

```hcl
import {
  to = anthropic_workspace.research
  id = "wrkspc_01AbCdEf23GhIj"
}
```

Then generate the resource block:

```bash
terraform plan -generate-config-out=generated.tf
```

The output isn't always complete. Secrets, skill files and sensitive URLs are missing from it, so add those values in `generated.tf`. Run `terraform plan` to check the result, and run `terraform apply` to finish the import.